**What does the `meta` part of the QuickDesign CLI actually cover?**

The QuickDesign CLI (the npm package `@quickdesign/cli`) has a command group called Deploy Meta, invoked as `quickdesign meta …`. It wraps the `/api/deploy-meta/*` routes of the QuickDesign BFF and splits into two halves. The publish half takes designs from your QuickDesign library and turns them into Meta ads, chiefly through `quickdesign meta publish`. The analytics half reports on your own Meta ad performance, using commands such as `quickdesign meta insights`, `quickdesign meta report` and `quickdesign meta radar`. Both halves require your Meta (Facebook) account to be connected to QuickDesign first.